**I'm new to all this. If I ask Claude, with the Zoom plugin, how to show contents in a Zoom App via the Meeting SDK, what is it supposed to do with that question?**

It should first ask which experience you want. The Zoom Apps SDK skill (`zoom-apps-sdk`) in the partner-built Zoom plugin, in Anthropic's knowledge-work-plugins GitHub repository, covers the question “show contents in Zoom App via Meeting SDK”. It tells Claude to first clarify whether you want something inside Zoom or embedded in your own product. The wording blends two tools: the Zoom Apps SDK builds web apps that run inside the Zoom client, and the Meeting SDK embeds Zoom meetings in your own app.